An engineer is asked to review what an integration can do before his team uses it to build small internal applications. He wants the exact tool names, not a summary.

The Type plugin for Claude, which connects Claude to the shared team workspace Type, lists sixteen app-related tools on its Claude marketplace page. Each begins with the prefix `type_apps_`:

```
type_apps_checkout
type_apps_deploy_development
type_apps_get_access
type_apps_get_build
type_apps_get_publish_approval
type_apps_list
type_apps_logs
type_apps_prepare
type_apps_publish
type_apps_publish_first
type_apps_resolve
type_apps_resolve_session
type_apps_save_source
type_apps_scaffold
type_apps_set_access
type_apps_share
```

The listing gives these as names only. It separately states that the plugin lets users build apps and dashboards in their Type workspace, which is the capability that the engineer's team is after.